**Q: Which Claude model responds quickest, and what do I give up to get that?**

Claude Haiku is Claude's fastest model. It was built specifically for applications where response time is critical. What you give up is peak intelligence, because Haiku is optimized for speed and cost efficiency rather than maximum intelligence. You keep Claude's core capabilities: Haiku handles text generation, coding and image analysis, as Claude Opus and Claude Sonnet do. For a task that needs Claude's highest level of intelligence, Opus is the family to use, at the price of moderate latency and higher cost.